**Decision guide: choosing a Claude legal plugin for an in-house team**

Anthropic released 12 practice-area plugins for Claude, each built around one legal role and downloadable from the Legal Marketplace. Eight are matched to kinds of work below; the remaining four are Litigation Legal, Law Student, Legal Clinic, and Legal Builder Hub.

- **If the work is vendor agreements and NDAs,** choose Commercial Legal. It reviews them against your playbooks and routes escalations with a plain-language summary for business stakeholders.
- **If it is M&A,** choose Corporate Legal for data room diligence, disclosure schedules, board consents, and the closing checklist. It can be configured for board work, public-company governance, or entity compliance.
- **For workforce matters,** Employment Legal covers hires, terminations, worker classification, leave deadlines, and investigations. Its policy drafts have state-specific rules built in.
- **For privacy,** Privacy Legal reviews data processing agreements (DPAs) against your playbook, triages impact assessments (PIAs and DPIAs), prepares data subject access request (DSAR) responses within statutory timelines, and flags gaps between written policy and actual practice.
- **When a product is launching,** Product Legal runs the review against your internal framework, checks marketing claims for substantiation, and answers risk questions from across the business.
- **When rules are changing,** Regulatory Legal monitors developments, filters them to your materiality threshold, compares new rules with your policy library, and tracks gaps and comment deadlines.
- **For AI use,** AI Governance Legal triages use cases against your governance tiers, runs impact assessments, reviews vendor AI terms, and can draft a starting AI policy.
- **For intellectual property,** IP Legal does trademark clearance and freedom-to-operate triage, drafts and answers cease-and-desist letters, handles DMCA takedowns and open-source compliance, and screens invention disclosures.